**Reference: The 14 Tools Named in the Civic IQ Listing**

The Claude marketplace page for Civic IQ (claude.com/marketplace/plugins/civic-iq) describes sales intelligence for selling to US state and local government, covering open RFPs, pre-RFP meeting signals, agency contacts and vendor spend. It names 14 tools, in this order:

1. `account_details`
2. `create_alert`
3. `delete_alert`
4. `discover_contracts`
5. `find_nearby_agencies`
6. `find_vendors`
7. `get_contacts`
8. `get_workspace_signals`
9. `list_alerts`
10. `list_digest_workspaces`
11. `search_rfps`
12. `search_signals`
13. `search_vendor`
14. `get_signal`

Three of the names refer to alerts: `create_alert`, `delete_alert` and `list_alerts`. In Civic IQ, an alert is a saved search, and Civic IQ emails the user new results from it either daily or weekly. Alerts are part of the paid plans and are not among the features of the free plan.

Alerts also mark the limit of what Civic IQ can modify. The listing states: "Managing your own alerts is the only thing it changes; everything else is read-only." Searching solicitations, looking up agency contacts and reviewing vendor spend are therefore read-only activities.

Three other names contain the word "signal": `search_signals`, `get_signal` and `get_workspace_signals`. Two contain "vendor": `find_vendors` and `search_vendor`.